Compliance reviewers who need transcripts for an electronic discovery (eDiscovery) export, or for enforcing data loss prevention (DLP), have to see what was said in their users' conversations with Claude apps and agents. In a Claude Enterprise organization, that access comes from the session endpoints of the Compliance API. They enumerate sessions from products like Claude Code and Cowork and retrieve each transcript. Organizations outside Claude Enterprise don't have these endpoints, and some products are covered only in beta.